**Which vault credential type renews its own token?**

A developer who doesn't want to write token-renewal code for an MCP (Model Context Protocol) server can leave that work to the platform. Claude Managed Agents refreshes certain vault tokens automatically, and it does so with the ordinary OAuth 2.0 `refresh_token` grant. Of the credential types that a vault stores, the one that receives this auto-refresh is `mcp_oauth`.